**How much was a ticket to Code with Claude London: Extended, and could anyone turn up?**

In-person attendance at Code with Claude London: Extended on 20 May 2026 was free, but not everyone could attend, because space was limited. Given the demand for in-person attendance at Code with Claude, Anthropic made invites to Extended to existing applicants. The day itself was intended just for independent developers and early-stage founders, and Anthropic had added it so that more people could have access to the event experience.